"Command blocked by security hook" is a troubleshooting case in Anthropic's Autonomous Coding Agent Demo from the claude-quickstarts repository. It means the agent tried to run a command that is not in the allowlist, the fixed set of bash commands the demo permits. According to the demo's README, this is the security system working as intended. If the blocked command is needed, it can be added to `ALLOWED_COMMANDS` in `security.py`.